**`defaultMode` set to `auto`**

`defaultMode` with the value `auto` is honored in a Claude Code self-hosted environment only when it comes from the image-wide or user-level settings file. A checked-out repository therefore can't grant itself auto mode, the permission mode in which a classifier model reviews actions before they run and blocks the ones it rejects. Self-hosted environments run cloud sessions on your own infrastructure through a runner process and are in public beta on Team and Enterprise plans.